Confirmation that Anthropic got your team's answer to an investigation request can be found in the Case bucket itself. With Enterprise Frontier Safeguards, in beta, Anthropic rewrites the Safety Case file as closed after reading a valid response file. Open the rewritten JSON and look inside its status for the reason. The value that proves receipt is `responded`, in the field `status.reason.type`.